A QA engineer had typed half a prompt in Claude Code and was speaking the rest when a coworker leaned over with a lunch question. The chatter is now showing up in his input. His usual fix is to let the text land and delete it by hand.

Claude Code CLI voice dictation can cancel a recording instead of finalizing it. He presses `Esc` or `Ctrl+C`. Claude Code stops the microphone, discards the transcript, and restores the prompt to what it held before the recording started, so his typed half is back and the lunch talk is gone.

The keys cancel dictation when no panel, question, or permission prompt is open. The cancelling press has no other effect: `Esc` doesn't interrupt Claude's response, and `Ctrl+C` doesn't clear the prompt.